A real-estate listing writer suspects its summarizing code path uses a stale system prompt and cuts the history one message short. The developer wants evidence from recorded traffic.

`prefix_diff.py`, the request-comparison script for preserved-thinking migration, can test both suspicions for on-demand compaction on the Claude API (beta `compact-2026-09-04`), provided the capture includes the compaction request itself, the one carrying `"compaction": {"type": "summarize"}`. With that request present, the script does three things:

- It checks the compaction request's `system` and `tools` against the conversation's.
- It compares the `system` and `tools` of the adopting request, the first to carry the `compaction` block, against the compaction request.
- It checks that the dropped range is exactly the messages the compaction request carried.

The first check would expose the stale prompt, and the third the off-by-one cut.